"Manage outside access" is the menu option that Owners of Claude Team and Enterprise organizations use to see and remove outsiders from an artifact. In Organization settings > Artifacts, look under Published artifacts for one marked Shared outside, open its menu, and select "Manage outside access." Select the remove button beside a person, then confirm with "Remove access" or "Remove invitation." This screen supports removal only; Owners can't change a person's access level there.